**Warning callers before a parameter disappears**

Callers of Anthropic's Python SDK get notice in two places before a parameter goes away. At runtime, passing it triggers a `DeprecationWarning` whose `stacklevel` is set so the warning points at the caller's own line. During type checking, a `@deprecated` overload flags the same call. Throughout this period the parameter remains in the signature and continues to function. The CLAUDE.md guide in `anthropics/anthropic-sdk-python` schedules the actual removal for the next major version, and that removal is written down in `MIGRATION.md`.